To make support agents more productive, responses can be generated from knowledge base articles once an incoming ticket has been analyzed and the customer's intent understood. Earlier tickets and related documentation add context so the reply is comprehensive. Claude, running in Amazon Bedrock, does this work inside a customer support automation platform that Anthropic profiled in a customer case study: Kodif.